A news-briefing app renders Claude's streamed response by listening only for incremental updates. Text shows up correctly, but web search results never reach the screen.

The cause lies in how the Claude Messages API streams content blocks, the items of a Message's `content` array. A block has a `content_block_start` event, any number of `content_block_delta` events, and a `content_block_stop` event, and that number can be zero. These blocks arrive whole, with no deltas:

- `redacted_thinking` blocks, unless the request asks for token estimates
- server tool results, such as `web_search_tool_result`
- the `fallback` block at each model boundary of a server-side fallback

A handler that only reads `content_block_delta` events misses them. The briefing app should handle blocks without deltas, or use an SDK helper such as Python's `stream.get_final_message()`, which collects all events into the complete `Message`.